Checking the name and size of one known upload doesn't require looping over every file in the Claude Files API. When the file ID is already at hand, Anthropic's TypeScript SDK (0.119.0 or later) can read that file's metadata directly, with no beta header:

```typescript
const meta = await client.files.retrieveMetadata("file_011CNha8iCJcU1wXNR6q4V8w");
console.log(`${meta.filename} takes ${meta.size_bytes} bytes`);
```

In this snippet `client` is an `Anthropic` instance. The name comes from `meta.filename` and the byte count from `meta.size_bytes`, both returned by `client.files.retrieveMetadata()`. The Files API doesn't run on Amazon Bedrock or Google Vertex AI.